**Making Claude answer comments in a repository**

To get a reply from Claude each time someone writes `@claude` in an issue or PR comment, you need a workflow that triggers on new comments, checks out the code, grants the job its permissions, and passes an API key. This file does all four:

```yaml
name: Claude Code
on:
  issue_comment:
    types: [created]
  pull_request_review_comment:
    types: [created]
jobs:
  claude:
    if: contains(github.event.comment.body, '@claude')
    runs-on: ubuntu-latest
    permissions:
      contents: write
      pull-requests: write
      issues: write
      id-token: write
      actions: read
    steps:
      - uses: actions/checkout@v6
        with:
          fetch-depth: 1
      - uses: anthropics/claude-code-action@v1
        with:
          anthropic_api_key: ${{ secrets.ANTHROPIC_API_KEY }}
```

With `prompt` left out of the last step, this is the Claude Code GitHub Action in interactive mode.